`BetaSkill`, the Skill object of the Anthropic Go SDK's beta Skills service, had two fields renamed in version 1.68.0 (2026-08-27). The first rename also applied to `BetaSkillNewParams`:

```
DisplayTitle  -> DisplayName
LatestVersion -> LatestVersionID
```

`BetaSkillVersion`, the type for a skill version, changed in the same release. It became addressed by its `ID`, which has the form `skver_…`, and its Unix-timestamp `Version` field was removed.